A subtitle-translation studio has an old scoring script from a departed colleague and is also building a new eval for its Claude-powered translator. The lead wants to know whether either can be trusted.

Anthropic's eval health checklist for Claude apps serves both. It covers five areas: task design, harness design, metrics hygiene, grader design, and whether the eval can detect the change of interest, such as a rewritten prompt or a new model. It applies at three moments. During construction, each item is a requirement that the runner, grader and case set meet by default. For an existing eval like the old script, it is the verification to run. Once the new eval is built, it is run once more against that eval before the first full paid pass, and the findings are reported.